To get Claude to take a fresh look at a GitHub pull request in a repository where the managed Code Review service is turned on, you ask for it with a comment. Placement matters: the request goes in a top-level comment on the pull request. The text that requests the new review is `@claude review`.